Cutting down what a Claude Managed Agents (beta) agent can reach on the internet starts with writing out the hosts the task really uses. For an agent that installs packages and calls a single service, the cloud environment can permit that service's host together with the public registries and code hosts known as package manager hosts. The safer alternative to `unrestricted` that expresses this is `limited` networking, shown here as a JSON `networking` value:

```json
{
  "type": "limited",
  "allowed_hosts": ["api.example.com"],
  "allow_package_managers": true
}
```